`type` is the single required parameter of a threshold compaction edit, and it must be the string `"compact_20260112"`. Threshold compaction is the beta Claude Messages API feature (header `compact-2026-01-12`) that summarizes older context automatically. The edit's other three parameters are optional. `trigger` defaults to 150,000 input tokens, `pause_after_compaction` defaults to `false`, and `instructions` defaults to `null`, which means the model's default summarization prompt is used. The smallest valid configuration in Python is:

```python
context_management={"edits": [{"type": "compact_20260112"}]}
```